**Making each MCP Registry publish wait for a person**

Pausing every publish until a human approves it is the strongest safeguard recommended for a token that publishes to the MCP Registry (in preview) from GitHub Actions, and it comes from setting a required reviewer on a GitHub environment. Two weaker layers sit beneath it. Letting only reviewed, maintainer-approved code reach the token takes a deployment branch rule for the default branch and/or release tags plus required pull request reviews. The base layer is keeping the token in an Environment secret instead of a repository or organization secret.